**Rollout checklist: taking a Python application to Claude API version `2026-10-21`**

An API version is the dated version of the Claude API under which a request is made. This checklist is for applications that call Claude through the Anthropic Python SDK and need to adopt `2026-10-21`.

**1. Record the starting point.** In the environment that actually runs the application, display the SDK release that is loaded:

```python
import anthropic

print(anthropic.__version__)
```

**2. Choose the right target.** Release 2.0.0 of the `anthropic` package is the earliest that uses `2026-10-21`, so the target is major version 2. A 1.x release does not get you there, however recent it is.

**3. Plan for a major upgrade.** With this SDK, the API version moves with the major number. Raising only the minor number leaves requests on the same API version as before. Anthropic's guide "Migrating to API version 2026-10-21" explains how to upgrade.

**4. Keep the code at hand.** The SDK's source lives on GitHub at https://github.com/anthropics/anthropic-sdk-python, the repository `anthropics/anthropic-sdk-python`.

**5. Install, then print the version again.** Run the snippet from step 1 in the same environment. The first number in the output should now be 2.

**6. Investigate a mismatch before changing application code.** If the latest release was installed but new features you counted on are not there, the most likely explanation is that Python is still using an older version of the package. The value of `anthropic.__version__` shows which release the process really has, so check it in each environment that you upgrade.